Claude Managed Agents (beta) places no file-type allowlist on what a session can mount. The agent can work with any file type in its sandbox, the environment where a session's uploaded files are mounted. Source code, data files, documents, archives and binary files are commonly named categories, but they serve as examples only. A file whose extension falls outside those categories is still attached the same way: as an entry of type `file` in the session's `resources` array.